Ship the cache probe with the caching diff. The probe is a scratch script that sends one representative Claude API request twice, byte-identical, and prints the usage meters of both responses. When it accompanies a code change to prompt caching, such as a new explicit breakpoint on a static system prefix, the developer who receives the change can run it before and after and compare `cache_read_input_tokens` personally. Each run spends real tokens and may execute the project's tools, so a scratch environment is the target whenever those tools mutate state.